Where a file's content comes from determines whether you write `.await?` when preparing an upload in the beta Anthropic Rust SDK. A file on disk is read by an awaited call, and the content type is set afterward:

```rust
let upload = Upload::from_path("report.pdf").await?.content_type("application/pdf");
```

Content already in memory needs no await, but you supply a file name with it:

```rust
let upload = Upload::from_bytes("Crabs walk sideways.", "notes.txt").content_type("text/plain");
```

So the disk case uses `Upload::from_path()`, the memory case uses `Upload::from_bytes()`, and both share `.content_type(...)`.